**What exactly is being counted against `max_list_cost` in a Claude Managed Agents session budget? Which prices does it use?**

It counts list cost. For a budgeted session in Claude Managed Agents (beta), the platform takes everything the session consumes, prices it at public list rates, and keeps a running total. That total is the number compared with `max_list_cost`, and the session stops issuing new model requests once the total reaches it. When you choose a cap, think in public list prices, since those are the rates the budget applies. The cap's `amount` is in US cents, so `"500"` allows $5 of list cost. Java and PHP name the field `maxListCost`; C# and Go name it `MaxListCost`.